**The RAG context breakpoint in Claude prompt caching**

The RAG context cache is a segment of a Claude Messages API prompt that holds retrieved knowledge base documents (RAG stands for retrieval-augmented generation). It is a separate system text block with its own `cache_control` breakpoint, placed after the block of rarely changing instructions. With the tools and instructions cached at earlier breakpoints, the documents can be updated without invalidating either of those caches. The `system` argument in the Python SDK looks like this:

```python
system=[
    {
        "type": "text",
        "text": "You are a helpful research assistant with access to a document knowledge base.",
        "cache_control": {"type": "ephemeral"},
    },
    {
        "type": "text",
        "text": "# Knowledge Base Context\n\n[Documents...]",
        "cache_control": {"type": "ephemeral"},
    },
],
```